# Reference card: which ID field goes on which tool answer

Two events answer tool calls in Claude Managed Agents (beta, header `managed-agents-2026-04-01`). Both point at the call through the ID of the event that announced it, but they name the parameter differently.

| Event you send | Purpose | ID parameter | Java | PHP | C#, Go |
| --- | --- | --- | --- | --- | --- |
| `user.tool_confirmation` | Allow or deny a call | `tool_use_id` | `toolUseId` | `toolUseID` | `ToolUseID` |
| `user.custom_tool_result` | Return a custom tool's output | `custom_tool_use_id` | `customToolUseId` | `customToolUseID` | `CustomToolUseID` |

**Where the ID comes from.** A call reaches you as `agent.custom_tool_use`, `agent.tool_use`, or `agent.mcp_tool_use`. Custom tool calls and confirmations under a permission policy share one sequence: the event arrives, you answer according to its `evaluated_permission` (`evaluatedPermission` in Java and PHP, `EvaluatedPermission` in C# and Go), and the session continues after every blocking call is resolved.

**Custom tools.** A custom tool executes in your system. The `agent.custom_tool_use` event supplies its name and input.

- *Allowed:* run the tool and send the result event.
- *`ask`, then approved:* send the confirmation first, run the tool, and send the result. The same event ID is used twice, under two parameter names.
- *Denied:* leave the tool unexecuted and send no result. The server answers the call itself.

The two payloads for an approved `ask` call, written as Python SDK event objects, where `event` is the `agent.custom_tool_use` event and `output` is the tool's text:

```python
confirmation = {
    "type": "user.tool_confirmation",
    "tool_use_id": event.id,
    "result": "allow",
}
result = {
    "type": "user.custom_tool_result",
    "custom_tool_use_id": event.id,
    "content": [{"type": "text", "text": output}],
}
```